Existing installations carried over when Claude's three tabs for skills, connectors, and plugins were combined. Anthropic's changelog for Claude said that whatever a user had installed before the change stayed installed afterward. The change in question was the replacement of the separate Skills, Connectors, and Plugins tabs by a single page named Plugins.